Before wiring an agent into a ferry-timetable editor, its developer planned to write a small parser for the live feed: read lines, split frames, decode JSON, push results onto a channel.

The Claude Go SDK already wraps that feed. For a Claude Managed Agents session, `client.Beta.Sessions.Events.StreamEvents` returns a server-sent events (SSE) stream that is driven through four methods. `Close()` is deferred immediately after opening. `Next()` advances to the following event and serves as the loop condition. `Current()` hands back the event just reached. `Err()` is checked once the loop is over.

```go
stream := client.Beta.Sessions.Events.StreamEvents(ctx, session.ID, anthropic.BetaSessionEventStreamParams{})
defer stream.Close()

// send the user message here, after opening

for stream.Next() {
    current := stream.Current()
    fmt.Println(current.ID)
}
if err := stream.Err(); err != nil {
    panic(err)
}
```

Only events that occur after opening are delivered, so the user message is sent once the stream exists.